# Metadata only, the starting point for Claude spans

Metadata only is the content mode that Claude API OpenTelemetry tracing uses unless you pick another, and the Anthropic SDK spells it `metadata_only`. A content mode sets whether spans include model prompts and responses, and this one excludes them. Spans still carry identifiers, timing, status, and token counts. They also include text that you chose yourself, for instance the names and descriptions of your agents and tools and the names of your MCP servers.